Rulebooks at a small board-game publisher must meet a house checklist. The developer has been describing the job to an agent in one sentence and leaving the checklist out, on the theory that it can be added later.

In Claude Managed Agents (beta), a task with criteria attached is sent as a `user.define_outcome` event. It pairs a `description` of the task, in the manner of "Build a DCF model for Costco in .xlsx", with a `rubric` that holds the criteria. The `rubric` is required, so the checklist has to travel with the event. It can be written inline as `{type: "text", content}`:

```json
{
  "type": "user.define_outcome",
  "description": "Write the rulebook for a two-player tile game",
  "rubric": { "type": "text", "content": "Covers setup, turn order and scoring." }
}
```

A checklist that already exists as a file is referenced by ID instead: `{ "type": "file", "file_id": "file_01..." }`.